Exponential backoff and the `retry-after` header are the two ways that the Anthropic Rust SDK (beta) times its retries against the Claude API. When the response includes `retry-after`, the SDK waits as long as that header says before the next attempt. Otherwise it uses a short exponential backoff. This wait falls between attempts, and by default a request gets up to two retries.